Cart writes in the Claude for commerce shopping agent accept a product ID only if a catalog tool or an order tool returned it in the same session. An arbitrary ID cannot be written. A matching rule governs what the agent says: the products, prices, availability, and store terms it states come solely from tool results in the conversation. The shopping agent is the part of this open-source blueprint for commerce agents on Claude that customers use inside a business's app.